**Can someone show me a curl command for rejecting a connector request in Claude Enterprise?**

This calls the Claude API's Deny Connector Request endpoint:

```bash
curl https://api.anthropic.com/v1/organizations/connector_requests/$DIRECTORY_CONNECTOR_ID/deny \
    -X POST \
    -H 'anthropic-version: 2026-10-21' \
    -H 'anthropic-beta: ce-connectors-2026-09-16' \
    -H "Authorization: Bearer $ANTHROPIC_API_KEY"
```

Set `DIRECTORY_CONNECTOR_ID` to the `mcpd_`-prefixed ID of the connector's directory listing, and set `ANTHROPIC_API_KEY` to an Admin API key with the `write:connector_requests` scope. The command denies every member waiting on that connector. Because it sends no body, `block` keeps its default of `false` and the connector is not blocked. The `anthropic-beta` header is mandatory, as the Connectors API is in beta. It works for Claude Enterprise organizations only, and not for those with HIPAA readiness enabled.